**Which usage limits apply when using Claude inside Word**

The usage limits on a person's existing Claude account are the ones that govern their work with Claude in Microsoft Word. Someone on a Pro, Max, Team, or Enterprise plan who opens Word, activates the add-in, and signs in with a Claude account has that activity tied to the account. This holds for Claude for Word, Anthropic's Word add-in, when it is used through a Claude account sign-in.